The Models API on Claude Platform exposes `capabilities.thinking.types`, which shows the thinking type values that a Claude model accepts. Reading it is a quick debugging step when a Claude API request fails over its `thinking.type` setting, for example with the error `adaptive thinking is not supported on this model`. Compare the type in your request with the values reported for that model.